Streaming input is the Agent SDK way to send messages to a running agent, and it can replace single-shot calls in code that tracks todos. A single-shot call hands `query()` one prompt and reads the resulting message stream, which is the form that the Python and TypeScript todo-tracking examples for the Agent SDK take. In Python it looks like this, with the `env` entry opting in to the task-tracking tools:

```python
async for message in query(
    prompt="Build a complete authentication system with todos",
    options=ClaudeAgentOptions(env={"CLAUDE_CODE_ENABLE_TODO_TOOLS": "1"}),
):
    ...
```